A grader is provisioned automatically by the harness whenever an outcome (a target result for a session) is defined in Claude Managed Agents, which is in beta. Its job is to evaluate the artifact against the rubric, the markdown document of scoring criteria supplied with the outcome. It runs in a context window separate from the main agent's, which keeps the agent's implementation choices from influencing the evaluation.